Someone who runs ads on Facebook and Instagram and wants Claude to audit them, check Meta Pixel and Conversions API, write creative drafts, or lay out read-only improvements for Meta Ads can find a plugin for those four jobs in the Claude marketplace. It bundles 10 instruction-only skills under the name Facebook Ads Optimizer - Automations.app.